**Bedrock is Bedrock, right? I assumed Claude Haiku 4.5 would have the same ID on `bedrock-mantle` as on `bedrock-runtime`.**

For Claude models before the 4.6 generation, the two Amazon Bedrock endpoints differ. `bedrock-runtime` uses dated IDs, such as `anthropic.claude-haiku-4-5-20251001-v1:0` for Claude Haiku 4.5, and you call them with an inference profile prefix like `global.` or `us.` added to the front.

`bedrock-mantle` lists these earlier models by an ID that has no date. Claude Platform on AWS and Microsoft Foundry also list them without the date.

Take the exact string from the model table for the platform you're calling, since each of those three has a table giving the ID to use.